**Resolving AWS credentials on every Claude Code request**

Claude Code on Amazon Bedrock can consult the AWS credential provider chain for each API request instead of reusing credentials held in memory. This mode has a second consequence: the 60-second timeout on chain resolution no longer applies to those per-request lookups. To switch to it, set the variable `CLAUDE_CODE_SKIP_AWS_CRED_CACHE` to `1`, shown here for PowerShell:

```powershell
$env:CLAUDE_CODE_SKIP_AWS_CRED_CACHE = "1"
```